Code written for Claude Sonnet 5 that switches thinking off with `thinking: {"type": "disabled"}` can break when it is pointed at Claude Sonnet 5.5 (`claude-sonnet-5-5`). The newer model takes a different value for skipping up-front thinking, and the request's effort level must be `high` or lower. The replacement to send is `thinking: {"type": "between_tools"}`.